Running a task in Claude Desktop with no approval prompts for tool use, file edits, or web fetches is what the "Skip all approvals" choice does, and it can put an organization's data at risk. It doesn't override tools that an administrator blocked or set to `ask`. In third-party (3P) deployments, people can pick it when the administrator sets `skipApprovalsEnabled` to `true`. That off-by-default key was added on 2026-12-24 in v20.3155.1.